`is_error` is the boolean on the Python Agent SDK's `ResultMessage` (the final result message) that is `True` when the conversation ended in an error state. It is always `True` on the `error_*` subtypes. It can also be `True` when `subtype` is `"success"`, in three cases that `stop_reason` distinguishes:

- `"refusal"`: the model declined to respond.
- `"tool_deferred_unavailable"`: a deferred tool was no longer available when the session resumed.
- Any other value: the turn ended on an error that Claude Code reported in place of a model response.